**Q: Is there a list somewhere of the known ways Anthropic's business-pulse skill can go wrong?**

Yes. The business-pulse skill, part of Anthropic's small-business plugin in the anthropics/knowledge-work-plugins GitHub repository, ships a reference file at `small-business/skills/business-pulse/reference/gotchas.md`. It covers four known failure modes, and each one is written as a Good/Bad pair that shows the wrong behavior next to the right one. The first is QuickBooks returning an unexpected state. The second is a Gmail auth failure in the middle of the pulse, which is the business briefing the skill produces. The third is asking the owner for permission before pulling data. The fourth is posting to Slack without explicit confirmation from the owner.